A general manager asks a simple question: how many parts does this plant have? The company's business system also lists items belonging to other sites, and nobody has recorded which ones are hers.

The data-consolidate skill in Claude for Manufacturing scopes every ERP (enterprise resource planning) pull by the `### ERP scope` section of the plant profile, which covers this plant's subsidiary, locations and parts.

With no scope set, Claude reports *scope not set* as a gap and asks, in so many words, "Which of these items are your plant's parts?" It shows what a filter would catch, as in the skill's example: "10 of 515 items start `PN-`". Claude never picks a filter silently, and it never answers "how many parts" with one figure until the scope is answered. The manager gets that question first.